**IAM roles and the tool that created them**

IAM roles are what you remove to end Anthropic's access to a customer-owned Amazon S3 bucket in Enterprise Frontier Safeguards (EFS, in beta). Use the same tool that created them, whether that was CloudFormation, Terraform or your own tooling. Removing the roles doesn't empty the bucket: Sealed Safety Data remains until you delete it. Where the bucket holds Transcripts and Safety Cases, its lifecycle rules go on expiring those files until you change the rules.